When students are meant to divide a number line on their own, they need a line with labels at its two ends and nothing in between. In the `k12-lesson-plan-creation` skill from anthropics/k12-teacher-skills, that is produced by setting `ticks: 0` on a `number_line` block in `lesson.json`. Leaving `ticks` out has a different result: the line is split into 10 evenly spaced segments. The end values come from `min` and `max`, and `marks` may be added optionally.

```json
{"type": "number_line", "min": 0, "max": 1, "ticks": 0}
```